**Test plan for a Python `send` function that manages its own message thread**

The function under test calls `client.beta.messages.create` on `claude-opus-5-6` and uses message threads, a beta of the Claude Messages API enabled with `message-threads-2026-08-12`. It keeps a `history` list and the last response id. A *continue* request sends only new messages against that id, and a *replay* resends the whole conversation with `thread={"type": "create"}`. Stub the client and check these cases, supplying each code at `error.details.error_code` in the error body.

1. **Recoverable continue failures.** Fail a continue request with `thread_not_found`, then in separate runs with `thread_already_continued` and `thread_continue_in_flight`. Each time, the next call must be a create request containing `system`, the full history and the new messages.
2. **Unrelated failures.** Fail a continue request with a code that is none of those three and is not `thread_unsupported_request`. The exception must reach the caller.
3. **A conversation that can't be stored.** Let a replay succeed, then fail the following continue request with `thread_not_found`. The function must stop threading this conversation and must not replay again.
4. **Shape of the fallback.** After case 3, inspect every later call. It should match the request below, with no `thread` and no thread beta.
5. **Refusal.** Return a reply whose `stop_reason` is `"refusal"`. The stored id must be cleared and `history` must be unchanged, so the next call is a full create request. The caller then drops or rephrases the refused messages, while still answering any pending `tool_use` with a `tool_result`.
6. **No early bookkeeping.** After any raised error, `history` must have the same length as before the call.

```python
client.beta.messages.create(
    model="claude-opus-5-6", max_tokens=16000, cache_control={"type": "ephemeral"},
    system=SYSTEM,
    messages=history + new_messages,
)
```